# Rollout checklist for Unified Claude in Claude Desktop on 3P

Current versions of Claude Desktop on third-party platforms (3P) turn on Unified Claude by default. It gives users a single **Claude** tab for quick chats and longer agentic tasks and leaves Code separate. Work through these checks before you update devices.

1. **Decide whether you want the Claude tab.** A `false` value in `chatTabEnabled`, `chatAdvancedFileAnalysisEnabled`, or `coworkTabEnabled` doesn't stop the default from turning on chats and tasks. Since December 17, 2026, that holds even for a configuration that relied on those keys to leave only Code on. A Code-only setup needs `desktopHome` set to `off`, which the Enterprise Admin Console handles if your settings left only Code on.
2. **Know where the switch is.** Enterprise Admin Console users find **Unified Claude** under **Allowed surfaces**, on the **Capabilities** page under **Desktop 3P** in **Organization settings**.
3. **Prepare the network.** A device that can run Claude's virtual machine needs the VM workspace bundle. One that lacks it fetches more than 1 GB from `downloads.claude.ai` at the user's first new conversation, so adjust any proxy or firewall that limits downloads.
4. **Extend retention to tasks.** If `chatSessionRetentionDays` is in use, add `taskSessionRetentionDays`, which applies to all tasks, new conversations that start as tasks included. The name to use is `coworkSessionRetentionDays` on a Claude apps gateway and before Claude Desktop 19.28495.0.
5. **Tell users about their history.** Their earlier chats and tasks are kept and appear together in the sidebar.